A contractor is about to package an agent into a container on his own workstation and wonders whether the processor type of the build matters for where it will run. For riv2025-long-horizon-coding-agent-demo, the archived demo that builds apps from GitHub issues, it does. The project's CLAUDE.md states that Docker images must be ARM64, because AWS Bedrock AgentCore, the service hosting the agent, runs on Graviton.

The rule in that file is to always build with `--platform linux/arm64`, which names the target architecture explicitly. The image goes to ECR, and `make show-config` displays the ECR URI to substitute in these commands:

```bash
docker build --platform linux/arm64 -t <ECR_URI>:latest .
docker push <ECR_URI>:latest
```